Four values have to be filled in before the memory distillation prompt in Anthropic's claude-cookbooks repository is complete: where the memory directory is, which transcript files to process, and what the two predefined agents are called. The directory goes into `{mem_dir}`, and the agent names go into `{analyzer_name}` and `{organizer_name}`. The transcript files are marked off with tags:

```
<inputs>
{input_paths}
</inputs>
```

These four placeholders belong to `work_request.md`, the Claude Managed Agents example template found under `managed_agents/example_data/memory_distill/prompts/`.